Naming a sibling organization in `organization_id` with a key that cannot read linked organizations, such as a plain `read:plugins` key, makes the Claude Enterprise Plugins API respond with `404`. A key that is allowed to read linked organizations can meet the same status for other reasons. The organization it named may sit outside the key's parent, or the Plugins API may be unavailable to that organization. All three cases share the `404` code.